**The `./` prefix rule for Claude Code plugin paths**

The `./` prefix is mandatory on every component path in a Claude Code plugin manifest (`plugin.json`), and each such path is read relative to the plugin root. Two keys take one additional form. `skills` accepts `"."`, which like `"./"` denotes the plugin root itself. `mcpServers` accepts an `https://` URL to an MCP bundle. A path written without the prefix, such as `commands/foo.md`, fails validation.

```json
{ "commands": ["./commands/foo.md"] }
```